**OTLP export failures in the Claude Agent SDK**

OTLP (OpenTelemetry Protocol) export from the Claude Agent SDK fails silently by default. If the endpoint is unreachable or rejects the data, your application sees no error. The agent carries on running, and the Claude Code CLI, the child process that performs the export, discards the telemetry. To verify a setup, wait for the task to complete and then check the collector's logs for incoming spans, metrics, and log events.